The maintainer of a tabletop role-playing game master bot has working code that pauses, asks Claude for a history summary, and swaps it in. She wants the story to keep flowing during that step and fears a rewrite of her parsing and error handling.

Very little has to move. Background compaction on the Claude API (beta, header `compact-2026-09-04`, select models) differs from the regular compaction loop in two places. First, the compaction request runs while the conversation carries on with its full history. Second, the swap is deferred until the compaction block arrives, and it must then keep any turns added meanwhile.

Everything else carries over: the request she sends is identical, the block that comes back is identical, continuing from the summary works as before, and so does her handling of a missing summary or an error.